# Inference hooks glossary

**AI security server.** An HTTPS service operated by a Claude Enterprise organization or by its security vendor. With Inference hooks, Anthropic passes the conversation transcript of a governed prompt to this server before inference runs and waits for its decision. A request that the server denies never reaches the model, which is how security and compliance teams enforce data policies inline.

**Hook event.** A moment at which the server is consulted. Three exist: `prompt`, `tool_call` and `file`. The `prompt` event fires a single time per governed inference request, ahead of inference, and depends on the **Check prompts and tool calls** setting, which starts out on.

**Verdict.** The server's answer, a small JSON object. This one lets inference go ahead:

```json
{"action": "allow"}
```

A deny verdict supplies the reason shown to the user in its `deny_reason` field.

**Verdict timeout.** The time the server has to answer. The organization configures it, and the default is 5 seconds.

**Circuit breaker.** A mechanism tripped by sustained failures attributable to the server. Once it trips, Anthropic no longer contacts the server and handles every request by the organization's failure handling setting, which either blocks requests or lets them through uninspected. An automatic reset is possible when the server returns verdicts again.

**Shadow mode.** A way to watch verdicts on live traffic while none of them is acted on.

**Rollout percentage.** The fraction of requests, chosen by the organization, that gets inspected.

**Exclusion.** An exemption from enforcement. It reaches only members who are set to **Custom roles** and are also assigned a role the organization has chosen.